**Q: Claude Sonnet 5 is open on Bedrock, so I figure Sonnet 5.5 and the newer Opus models are too. Right?**

Don't count on that, because Amazon Bedrock sets access criteria separately for every Claude model. Four models are served on `bedrock-mantle`, Bedrock's Messages API endpoint for Claude, without being listed as open to all customers:

- Claude Opus 5.5: `anthropic.claude-opus-5-5`
- Claude Opus 5: `anthropic.claude-opus-5`
- Claude Sonnet 5.5: `anthropic.claude-sonnet-5-5`
- Claude Haiku 5.5: `anthropic.claude-haiku-5-5`

To learn what each one requires, open Amazon Bedrock model access in the AWS console at `https://console.aws.amazon.com/bedrock/home#/modelaccess`. The open status of Claude Sonnet 5 applies to that model and tells you nothing about the criteria for Claude Sonnet 5.5.